Priya, an associate at a small investment firm, is told on Monday morning that the partners want to understand a corner of the industrial economy she has never covered. She needs four things: a picture of how the industry works, a view of who competes with whom, a comparison of similar companies, and a few names worth a closer look.

Market Researcher, a plugin listed in the Claude marketplace on claude.com, matches that list. It starts from a sector or a theme and produces an industry overview, a competitive landscape, peer comps (comparisons across a set of similar companies) and an ideas shortlist. Priya can find it at claude.com/marketplace/plugins/market-researcher, where the listing has an "Add to Claude" button. Her starting input would be the sector the partners named.